An internal-tools engineer at a logistics company builds an alert that fires when teams run out of their Claude allowance. It watches for HTTP 400 with error type `invalid_request_error`, the response the Claude API returns once usage reaches a spend limit that the organization set itself. The alert stays silent when colleagues using Claude Code go over their workspace's limit and report 429 errors.

The gap exists because limits on the Claude Code workspace are checked separately. A Claude Code request above that workspace's limit can get a 429 carrying a `retry-after` header in place of the 400. The engineer's alert therefore needs two cases: the 400 whose message begins `You have reached your specified API usage limits` or `You have reached your specified workspace API usage limits`, and a possible 429 with `retry-after` on Claude Code requests.